The preferred terms list in the brand-review skill of Anthropic's Marketing plugin pairs words to use with incorrect alternatives. It chooses "email" over "e-mail", with no hyphen, and "website" over "web site", as one word. It also treats "data" as singular, preferring "data is" to "data are", with one exception: the plural is used when the publication requires it.